**Why an MCP 2026-07-28 client never sends a response**

A client written for revision 2026-07-28 of the Model Context Protocol (MCP) sends JSON-RPC requests and notifications, but no JSON-RPC responses. Even a server that needs client input does not open a request of its own: it replies with an `InputRequiredResult`, and the client retries its request. The rule behind this one-way flow is the requirement that servers MUST NOT initiate JSON-RPC requests.